`FDA-Clinical-Protocol-Template.md`, from the clinical-trial-protocol skill in anthropics/healthcare, offers customizable example text in Section 7.3 on what happens before a participant is deemed lost to follow-up. The investigator or designee makes every effort to regain contact: where possible, 3 telephone calls and, if necessary, a certified letter to the participant's last known mailing address, or local equivalent methods. These attempts should be documented in the medical record or study file. If the participant continues to be unreachable, he or she is considered to have withdrawn from the study with a primary reason of lost to follow-up.